Saved without complaint but refused on every run: a scheduled deployment on self-hosted Claude Managed Agents behaves this way when it was created through a personal sign-in and needs another person's skill, subagent, or memory store. Being an administrator doesn't change the outcome. Runs created with a person's sign-in act in that person's name and are limited to the default access of the `user` role, whatever role the person holds.